An astronomy club's image stacker launches a fresh shell for each command Claude requests, so nothing carries over. The Claude API's bash tool (`bash_20250124`) expects one lasting session, and this Python class provides it with three methods. `__init__` starts the process, `execute_command` returns output as one joined string, ending at a unique marker line called a sentinel, and `restart` kills, waits and reinitializes.

```python
import subprocess
import uuid


class BashSession:
    def __init__(self):
        keys = ["ANTHROPIC_API_KEY", "ANTHROPIC_AUTH_TOKEN", "ANTHROPIC_IDENTITY_TOKEN"]
        unset = [arg for key in keys for arg in ("-u", key)]
        self.process = subprocess.Popen(
            ["/usr/bin/env", *unset, "/bin/bash"],
            stdin=subprocess.PIPE,
            stdout=subprocess.PIPE,
            stderr=subprocess.STDOUT,
            start_new_session=True,
            text=True,
        )

    def execute_command(self, command):
        sentinel = f"__CLAUDE_BASH_DONE_{uuid.uuid4().hex}__"
        self.process.stdin.write(f"{command}\necho {sentinel}\n")
        self.process.stdin.flush()

        output = []
        for line in self.process.stdout:
            if sentinel in line:
                break
            output.append(line)
        return "".join(output)

    def restart(self):
        self.process.kill()
        self.process.wait()
        self.__init__()
```

It has no timeout. A complete implementation needs one that kills a hung shell and everything it started, then restarts the session.